The clinical-trial-protocol-skill, part of the anthropics/life-sciences repository on GitHub, begins its Full Workflow Logic with a check for the file `waypoints/intervention_metadata.json`. A waypoint is a file in which the skill saves its data between steps. When that metadata file exists, the skill loads it, inspects the `completed_steps` array and resumes from the next incomplete step. When no metadata file exists, the workflow starts from Step 0, which collects information about the device or drug.